Spotting payment failures, checkout issues and lost sales opportunities is one group of tasks that a Claude marketplace listing claims for a WooCommerce support plugin. A second group covers writing personalized draft answers to questions about refunds, shipping and orders, putting tickets in priority order, and producing reports that go to the user's WordPress developer. The plugin listed with these tasks is WooCommerce Customer Support by Chatway.